**Q: We say "traveler" and "cell" on our floor. Will Claude for Manufacturing reports force different terminology on us?**

No, the plant's own words are what gets displayed. Group 5 of the plugin's onboarding interview has Claude capture your word for each of the six join keys (the identifiers the `data-consolidate` skill joins on) and for your organizational units. It asks whether you say job, work order or traveler, and cell, line or work center. The canonical names live in `data-consolidate/reference/join-keys.md`. When one of your words collides with a term the plugin's build uses, both are recorded. "Work order" is the one that always collides, because maintenance systems call repair tickets work orders too.